Before approving a pull request, a QA lead spots an unfamiliar keyword in the input schema of a Model Context Protocol (MCP) tool. His pipeline runs every schema through an older JSON Schema validator, and he fears the build will fail.

The keyword is `x-mcp-header`, which SEP-2243 (created 2026-02-04, covering MCP's Streamable HTTP transport) introduced to mark a tool parameter for mirroring into an HTTP header. According to that proposal, adding it does not break existing schema validation: JSON Schema validators ignore unknown keywords by default, and tools that don't understand the extension simply skip it. The `x-` prefix follows the extension-keyword pattern widely used in ecosystems like OpenAPI, so it is familiar to tool authors and SDK developers.

He can approve the change as long as his validator keeps that default behavior. SEP-2243 is Final, and the current MCP specification is the authority on later changes.